**Q: The Claude for Financial Advisors README lists 23 connectors, so the plugin was tested with all of them, wasn't it?**

The README doesn't claim that. It says Anthropic's Claude for Financial Advisors plugin, which bundles advisor skills and connectors into a single install, has been tested with nine named partners: BlackRock, Charles Schwab, Addepar, Envestnet, iCapital, Orion, Wealthbox, Wealth.com and Zocks. The README's connector table is longer than this list. According to the README, advisors choose which of the nine to connect during guided setup, and the plugin's guided first-run setup is the `/onboarding` skill.